A developer builds a dashboard that pairs each archiving of a code-scan run with its later restoring by matching IDs, and some pairs fail to match. The cause is how the Compliance API identifies scans in Claude Code Security run events.

In `GET /v1/compliance/activities`, the `claude_code_security_scan_run_updated` activity records a single scan run being archived, unarchived, or resumed after a billing pause. Its `scan_id` is the tagged ID of the scan that the request named. For archive and unarchive, that can be any scan in the run, not necessarily its canonical scan (the one with `run_index=0`). For resume, `scan_id` is the paused scan.

Two events about the same run can therefore carry different `scan_id` values. His dashboard shouldn't treat `scan_id` as a stable key for the run or assume that it points to the canonical scan.